**Q: Hi! The "Let Claude work across apps" option went off for us at some point and I'd love to know when. Someone also adjusted monitoring export for the Office agents. Can the Compliance API show either one?**

It logs both. The Compliance API's activity feed records the organization's "Let Claude work across apps" setting being turned off as `org_work_across_apps_disabled` and turned on as `org_work_across_apps_enabled`. Updates to the Office agents' OpenTelemetry monitoring export settings appear as `org_office_agents_otlp_settings_updated`. Cowork's export settings use a different type, `org_cowork_otlp_settings_updated`.

```http
GET /v1/compliance/activities?activity_types[]=org_work_across_apps_disabled&activity_types[]=org_work_across_apps_enabled&activity_types[]=org_office_agents_otlp_settings_updated
```